**Is the `region` field just a label for the record?**

*I registered `us-east-1`, but ops may create the bucket somewhere else. I figured Anthropic finds it by name.*

The field has to match the bucket's real location. With Enterprise Frontier Safeguards (EFS, in beta) customer-owned storage on Amazon S3, `provider_config.region` in the Claude Admin API registration names the AWS region that your bucket is in. If you registered `us-east-1` and the bucket ends up in another region, activating the bucket fails. The choice is also limited, because the region must be one that Anthropic supports. Since a bucket can be registered before it's created, agree on a supported region with your ops team first, then use that same value in both places.